**Organization-wide activity over a date range in the Claude API**

When the question is how much activity a whole organization had across a date range, the Claude API's Analytics group has an endpoint for it. Other Analytics endpoints, such as those for users, skills or connectors, report on a given day. The one that takes the organization-wide view over a range of dates is Get Activity Summaries:

```http
GET /v1/organizations/analytics/summaries
```